When a developer inherits the tool that writes on-air blurbs for a community radio station, the handover note says only that it "talks to Claude via bedrock-runtime". He knows the plain Bedrock name, and the suffix makes him wonder whether the station is on a reduced variant with fewer models to choose from.

The tool's prompts go to the Messages API, the interface for prompting Claude directly. Amazon Bedrock (bedrock-runtime) is one of the seven platforms that support it, and its status matches that of Amazon Bedrock: Available, for all models. The Messages API is marked stable on both.

Model coverage for this API therefore gives him no reason to move the station from one to the other. He can leave the integration where it is and expand the handover note to the full name, "Amazon Bedrock (bedrock-runtime)", since the two are named separately.